Who tells the model that a tool call hasn't finished yet? The answer separates two Claude Platform features. When the developer's own code reports the call as still running and delivers the result afterward, that is the Messages API's async tools. When the server does this work and a call receives no more than one result, that is Claude Managed Agents async tools, a separate feature.